The Binder Gauntlet PD-L1 back-test, in Anthropic's life-sciences repository, ran five seeds per program and kept the best, and it showed that this practice hides how marginal some hits are. Natural PD-1's Protenix value rested on one seed of five and avelumab's on one or two. BMS-936559's heavy–linker–light single-chain construct rested on none, with a best Protenix interface confidence (ipSAE) of 0.46. By contrast, the de novo binder DBL2_02 and the engineered PD-1 were placed on all five seeds by all three programs: fast ESMFold2, full ESMFold2 and Protenix.